A theatre-ticketing company's agent drafts show blurbs from producers' pages. Today it still chats and writes files, but every attempt to read a page fails, and nothing in the agent or its environment has been edited.

An organization-wide switch may be responsible. On the Console's Capabilities page, `https://platform.claude.com/settings/capabilities`, an admin can turn web search or web fetch off for the organization, and that setting also applies in Claude Managed Agents sessions. Calls to the disabled tool return an error result to the agent, and the session continues, which matches an agent that keeps working but cannot read pages.

Having `"enabled": true` on the `web_fetch` entry in `agent_toolset_20260401` does not make the calls succeed while the organization has the tool off. The developer asks an admin to check the web fetch setting on that page.